**Keeping the outcome of finished work, dropping the detail**

Once a support ticket is resolved, an agent working through a queue needs its outcome more than its full tool results. A Claude Cookbook run from November 24, 2025 reduced TICKET-1 to a few lines: account locked with the unlock email link not working, category account, priority high, team account-services, status resolved, plus one line describing the response. The complete draft and the tool output were gone. Such records came from the summary written by SDK-based compaction, enabled with `compaction_control` on the Anthropic Python SDK's beta tool runner (`client.beta.messages.tool_runner`, SDK 0.74.1 or later). With Opus 4.6, server-side compaction is the recommendation.